Before a roadmap meeting, product manager Luis needs to know which complaints customers raise again and again, and which ones deserve attention first. Reading every support thread by hand would take him days. The Intercom Analysis skill, one of three core skills in the Intercom plugin for Claude Code, is built for this. It activates automatically when Luis asks questions about his support data, so he does not need to call it by a command. The skill retrieves conversations from the connected Intercom workspace, identifies recurring themes across them, and produces pattern reports that include prioritized recommendations. Luis can bring such a report to the meeting as a summary of the themes and a ranked set of suggestions.